**Timeline: Claude on Amazon Bedrock up to general availability**

This sequence follows Anthropic's announcement of September 28, 2023 about Claude on Amazon Bedrock, the fully managed foundation model service for Amazon Web Services (AWS) customers.

**April.** Anthropic announced its integration with Amazon Bedrock.

**From April to September.** Enterprises took up Claude in what Anthropic called "strong organic adoption". LexisNexis, Lonely Planet and Ricoh USA were the three companies that Anthropic listed as examples.

**Shortly before September 28, 2023.** Anthropic shared that it would offer secure customization and fine-tuning of Claude models through Amazon Bedrock. It said this technique uses AWS customers' own expert knowledge and proprietary data to optimize Claude's performance, so that results are more relevant and the potential for harmful outputs is limited.

**September 28, 2023.** Claude was announced as generally available on Amazon Bedrock. Anthropic said this meant that every AWS customer could now build with Claude.

**In progress on that date.** Bridgewater Associates, an asset management firm, was creating an AI-enabled Investment Analyst Assistant with Claude on Amazon Bedrock. Its purpose was to support the junior members of Bridgewater's team.

**Still ahead on that date.** Anthropic said that in the coming months it would announce more application layer solutions to help organizations get the most value out of Claude.